A publisher's assistant turns manuscript chapters into narrated audio, and each chapter needs minutes of synthesis. An engineer inheriting the Claude Sonnet 5.6 project wants the order of events for keeping the editor's chat alive during that work.

Async tools on the Claude Messages API follow this sequence:

1. Claude calls the narration tool with a `tool_use` block.
2. The application starts the synthesis and replies right away with a `tool_result` block marked `status: "running"`.
3. The conversation goes on. Claude can make other calls and reply to the editor, and then it either ends its turn or waits by calling the wait tool, which the application declares and answers.
4. When synthesis returns its output, the application sends the outcome in another `tool_result` block, this time without `status: "running"`, which ends the call.
5. Claude answers.